**Workspace IDs on Java SDK requests and responses**

Reading the workspace ID from response headers got dedicated helpers in Anthropic Java SDK 2.55.0, released on 2026-08-18. Supplying a workspace ID on a request came afterwards and was aimed at multi-workspace credentials. It arrived on 2026-09-04 in version 2.61.0, as the request option named `workspace_id`.